**Suppose someone approves offline access for my app through Sign in with Claude and later changes their mind. Are they stuck, or can the link be cut?**

It can be cut from either side. The refresh token that your app receives with the `offline_access` scope belongs to a sign-in connection, and that connection can be ended by the user or by you as the app's developer. So the token, which lets your app get a new ID token without sending the user back to Claude, is attached to something that you don't control alone. Give every account another way to log in as well, since Anthropic doesn't notify your app if a user deletes their Claude account. Sign in with Claude is in beta, so behavior can change.